The Anthropic Python SDK, the library a Python program uses to call the Claude API, installs with pip under the package name `anthropic`. In the Claude Platform quickstart, that install is the last of three shell lines. The first line makes a `claude-quickstart` folder and enters it, and the second builds a virtual environment named `.venv` and activates it, so the package lands inside the project.

```bash
mkdir claude-quickstart && cd claude-quickstart
python3 -m venv .venv && source .venv/bin/activate
pip install anthropic
```